After a puzzling week at a board-game marketplace, the lead developer wants to look back over what has been happening in the company's Claude organization. So far she has pieced it together from chat messages.

Audit and activity data for an organization comes from the Compliance API. The credential deserves a check before she writes code: a Console Admin API key (starting `sk-ant-admin`) reaches only part of the Compliance API. If the data she wants lies outside that part, the key she uses for everyday Admin API work won't return it, so she should compare the key types during Compliance API setup.

A team on Claude Platform on AWS has a related control. There, the Compliance API setting is read and changed through get and update on `/v1/organizations/compliance_settings`, called at the platform's base URL with the platform's credentials.